Field technicians at Rosa's solar company join support calls from rooftops with patchy signal, and she wants her web page to record each time someone drops out and with what code.

Her page uses Client View in the Zoom Meeting SDK for Web. The Zoom plugin's error reference, in Anthropic's knowledge-work-plugins repository, monitors connection changes by registering a listener for `onMeetingStatus`:

```javascript
ZoomMtg.inMeetingServiceListener('onMeetingStatus', (data) => {
  // status: 1=connecting, 2=connected, 3=disconnected, 4=reconnecting
  if (data.status === 3) {
    console.error('Disconnected:', data.errorCode);
  }
});
```

The callback receives a `data` object whose `status` is a number: 1 for connecting, 2 for connected, 3 for disconnected and 4 for reconnecting. Testing for 3 separates a disconnect from a reconnection attempt, which has status 4. On a disconnect, Rosa logs `data.errorCode` and can look that code up in the same reference.